**Do I need `claudeMdExcludes` to keep the web team's CLAUDE.md out if I always launch Claude Code in `packages/api/`?**

Not in that case. `claudeMdExcludes` is the setting that excludes CLAUDE.md instruction files for packages you never work in. A session started from `packages/api/` loads the root CLAUDE.md and `packages/api/CLAUDE.md`, and it skips those of sibling packages such as `packages/web/CLAUDE.md`. They are out of scope already, so there is nothing to exclude.

The setting becomes relevant if you sometimes start sessions from the repository root too. For that, add `claudeMdExcludes` to `.claude/settings.local.json` at the repository root instead of the package's settings file.